**iOS Simulator** is the item you select to open the iOS Simulator pane by hand in Claude Code Desktop. You can find it in the session's title bar or in the side panel. Selecting it is possible once the session has a simulator attached or Claude Code detects iOS app work. The pane, which shows your app running in Apple's iOS Simulator, is in public beta on macOS.